Every hour, a script at a museum audio-guide company looks up where the Claude API currently lives and rewrites the firewall to match, because its author assumed the addresses would drift. Anthropic services use fixed IP addresses for both outbound and inbound connections, and these don't change without notice, so static rules can replace the script. Some traffic does use other addresses.

The two directions are named from Anthropic's point of view. Inbound addresses are the ones the company's network connects to, so the guide app's calls to the Claude API need the inbound list: `160.79.104.0/23`, `153.61.224.0/22` and `2607:6bc0::/48`. Outbound addresses are the ones Anthropic connects from when it reaches a customer's systems, such as an MCP server that offers tools to Claude. Those ranges are `160.79.104.0/21` and `153.61.208.0/20`.